**Q: Got a small Python helper for capping how much shell output goes back to Claude? A recursive `find` can get huge.**

Yes, and your application is where it has to happen: the Claude API doesn't truncate tool results, and an oversized request is rejected. For the bash tool (`bash_20250124`), cutting large outputs prevents token limit issues.

```python
def truncate_output(output, max_lines=100):
    lines = output.split("\n")
    if len(lines) > max_lines:
        truncated = "\n".join(lines[:max_lines])
        return f"{truncated}\n\n... Output truncated ({len(lines)} total lines) ..."
    return output
```

The function splits on `"\n"`. Output with at most `max_lines` lines (100 by default) passes through untouched. Anything longer is reduced to its first `max_lines` lines, followed by a note giving the total line count. Call it before building the `tool_result`.